The worker-classification skill in Anthropic's employment-legal plugin tells Claude to tag every citation with where it came from. Citations retrieved from a legal research connector get `[Westlaw]`, `[CourtListener]` or the MCP tool name. Web-search citations get `[web search — verify]`, citations recalled from training data get `[model knowledge — verify]`, and those the attorney supplied get `[user provided]`. The skill warns that citations tagged `verify` carry higher fabrication risk and should be checked first, and it says never to strip or collapse the tags.